At the start of term, a school administrator wants to tidy her department's charts. She needs a place to keep this year's files, a look at what is already stored, a few fresh pages, and a consistent appearance across them.

The Lucid connector in the Claude marketplace includes tools for handling Lucid documents and folders, alongside its diagram generation. For folders there are `lucid_create_folder` and `lucid_list_folder_contents`, which fit her first two needs. For starting documents there are two options: `lucid_create_blank_document` for an empty one and `lucid_create_document_from_template` for one based on a template. The tool `lucid_copy_document_style` concerns a document's style, and `lucid_get_document_metadata` gets a document's metadata, meaning information about the document. All six belong to an integration that works with Lucid documents from within Claude, so she can raise these tasks in the conversation.